Claude Cowork, Claude for Excel and Claude for PowerPoint each take one stage of Anthropic's workflow for updating a financial model after an earnings report. Claude Cowork pulls the earnings data through the S&P Global connector and cross-references it against the model in an attached folder. Claude for Excel is where the cell edits happen, with the workbook open. Claude for PowerPoint is where the slide for the meeting gets built, and the conversation from Excel carries into it.